**The tool call that needs no reply**

Code that handles Claude API responses answers ordinary tool calls with a `tool_result`, but one call in a tool search flow must be left unanswered. When Claude 4.5 or a later model searches the tool catalog, the work happens on Anthropic's servers and the result is already in the response. Two markers identify this call: an ID starting with `srvtoolu_`, such as `srvtoolu_01ABC123`, and the block type `server_tool_use`. A call to a discovered tool looks different, with type `tool_use` and an ID like `toolu_01XYZ789`.